Between 8 and 12 risks, each identified and quantified, is one measure of whether an initiation report goes deep enough. Other measures are 300-400 words of analysis for each executive on the management team, financial trends examined over 3-5 years, a detailed assessment of the competition and a comprehensive look at the business model. Together these form the analysis depth checks in the initiating-coverage skill's quality checklist, part of the equity-research plugin in anthropics/financial-services.